ECG/Cardiac Assessments is an "if applicable" item in the safety analyses of the clinical-trial-protocol skill in Anthropic's life-sciences repository. It covers two measures: the QTc interval (the corrected QT interval on an electrocardiogram) and LVEF (left ventricular ejection fraction). Both are summarized by mean, standard deviation and change from baseline. For QTc, the plan adds the frequency of QTc >480 ms or an increase >60 ms. For LVEF, it adds the frequency of a decline >10% or LVEF <50%.